**Questions about running a self-hosted worker inside a `limited` sandbox**

These answers cover Claude Managed Agents, which is in beta under the header `managed-agents-2026-04-01`.

**Why would a self-hosted worker be unable to report its results from a `limited` cloud sandbox?**
The worker delivers tool results as session events, and sending session events is a restricted Claude API call from that kind of sandbox. The worker's own credential earns no exception.

**Which error does the worker see?**
It sees 400 if its credential comes from the session's organization. If another organization owns the credential, it can see either 400 or 403.

**Would a Claude API access token do better than an API key?**
No. Access tokens fail in the same cases as API keys. Other Claude credentials that come from another organization fail on every restricted call.

**What else fails with the same errors?**
The same pattern of 400, or 400 or 403, covers creating or updating agents, sessions, environments or deployments, running or unpausing a deployment, adding a file to a session, rotating a repository's token, and redeeming a fallback credit, which happens in some Messages API requests.

**My worker runs there without errors. Is it exempt?**
It isn't. Before December 14, 2026, only three groups of calls fail: creating or updating an `mcp_oauth` vault credential with a `refresh` block, validating an `mcp_oauth` credential, and calls that change memory stores or memories. The session event error, like the rest, arrives in stages from that date. A call that still succeeds is one the rollout hasn't reached, so move the worker's calls out of the `limited` sandbox without waiting for the first failure.